**One of my MCP servers just isn't there when I use Claude Desktop over SSH. It's in claude_desktop_config.json. How do I find out why?**

Enter `/mcp` in Claude Desktop's prompt box. That opens the **MCP servers** dialog. Select the server there and read its status line, which tells you the reason. This check covers both situations for a server defined in `claude_desktop_config.json`: it is missing from the SSH session, or it doesn't start in that session.

One status line you may see is `Needs a browser sign-in on <host>.` In that case, get the server's sign-in link from a terminal on the remote machine and open it in a browser on your computer.